Obtaining a plugin's files as a zip in a Claude Enterprise organization begins with a version ID, because the shortcut `latest` is not accepted for downloads. Three routes supply the ID: the plugin's `served_version_id` (the version members are served), its `latest_version_id`, or a request to `GET /v1/organizations/plugins/{plugin_id}/versions/latest`. With the ID in hand and an Enterprise Admin API key carrying the `read:plugins` scope, request the Plugins API endpoint `GET /v1/organizations/plugins/{plugin_id}/versions/{version}/content`. It answers with the stored archive under the content type `application/zip`.